**Saving tokens without losing what Claude learned**

A long-running agent needs to shed old conversation content, yet it also needs its learned patterns to survive. The Claude API handles these two needs with separate mechanisms. Short-term material, meaning earlier thinking blocks and tool results, is cleared to save tokens, and that is the work of context editing. Long-term material lives in files that stay intact, carry over between sessions and remain available for Claude to query, which is the role of the memory tool, `memory_20250818`. The Claude Cookbook tutorial for Claude Sonnet 4.6, dated May 22, 2025, listed both as beta.